**My worry with handing Claude thirty comments at once is coverage. What wording asks it to check them all and not stop at a fixed number of hits?**

Anthropic's batch content moderation prompt for the Claude API ends with an "Important Notes" list, and two of its lines address this:

```
- Remember to analyze every message for a violation.
- Select any number of violations that reasonably apply.
```

The first tells Claude to assess each message in the batch. The second sets no quota on how many violations to report. The notes come after the messages, the unsafe categories and the JSON format. Batch size remains a separate consideration: larger batches might still bring a slight decrease in quality.